**Do all the auto-disable rules for Claude Managed Agents webhook endpoints kick in instantly, or does a struggling server get some slack?**

Two of the three rules are instant: a `3xx` response and a URL that resolves to a non-public IP each disable the endpoint immediately. The third, sustained failure, gives you room. It depends on how long deliveries have been failing continuously, not on how many have failed, and when it trips, `disabled_reason` becomes `auto-disabled after sustained delivery failures`.

A single `2xx` response resets that window. A server that stumbles on one flaky event therefore keeps its endpoint. The slack protects the endpoint only: an individual event is still dropped after its last delivery attempt fails, out of three at most.